To open a pull request from `my-branch` into `main` on a Claude Code self-hosted runner without the GitHub CLI, call GitHub's REST API and leave the `{owner}` and `{repo}` placeholders as written, since they are filled in for the current repository:

```bash
gh api repos/{owner}/{repo}/pulls -f title='Fix' -f head='my-branch' -f base='main'
```

`gh pr create` isn't available here, because Claude Code's built-in `gh` supports only `gh api`. It requires Anthropic-managed git and v2.1.287 or later, within the self-hosted environments public beta for Team and Enterprise plans.